When the image for a sports-highlights captioning worker is built, nobody knows yet where the identity provider's JWT will be mounted, because the operations team picks the path at deploy time. The developer currently patches the Anthropic settings file with a shell script on startup.

The patching is unnecessary. In a Workload Identity Federation profile, the file that tells the Claude SDK how to exchange that JWT for a short-lived Anthropic token, the `authentication.identity_token` block is optional. When it is omitted, the SDK falls back to the environment and uses `ANTHROPIC_IDENTITY_TOKEN_FILE` (a path to the JWT) or `ANTHROPIC_IDENTITY_TOKEN` (the JWT itself as a string).

```bash
export ANTHROPIC_PROFILE=production
export ANTHROPIC_IDENTITY_TOKEN_FILE=/var/run/secrets/anthropic.com/token
```

The profile ships in the image without the block, and each deployment sets the variable. With the file variant, the SDK rereads the file on every exchange, so tokens that rotate on disk stay current.